Advisors tend not to spot missing data by themselves, and a long unexplained pull can look like a hang. Both problems are handled by one message sent before Claude reads from several systems: what is about to be gathered, why, and which systems turned up no tools, each with an offer to connect that doesn't hold up the work. The research platform and an unconnected custodian are left out of it. Providers the advisor has said they lack are not mentioned again, and the finished document carries no "connect this" wording. These are rules of `/pre-meeting` in Anthropic's Claude for Financial Advisors plugin.